The effort parameter, which steers adaptive thinking, has a default on the Claude API that varies by model:

| Default effort | Models |
| :-- | :-- |
| `high` | Claude Opus 4.8, Claude Fable 5.2 |
| `medium` | Claude Opus 5.6, Claude Sonnet 5.6, Claude Haiku 5.5 |

Some Claude models are listed with no default effort value at all. That absence means the model does not support the effort parameter.